The code exchange in Zoom User Authorization OAuth is done by the app server, using the code that Zoom returned after the user allowed access. The OAuth guide of the partner-built Zoom plugin for Claude shows the request:

```
POST /oauth/token
grant_type=authorization_code
code={CODE}
redirect_uri={URI}
Authorization: Basic {CLIENT_ID:CLIENT_SECRET}
```

Zoom returns `access_token`, `refresh_token` and `expires_in`. The app stores the tokens encrypted, per user, and calls the Zoom API with the header `Authorization: Bearer {ACCESS_TOKEN}`.